**PDF support's limitation for coordinate mapping**

PDF support in the Claude API turns each page into an image on the server, at dimensions the developer does not control. Any box or point Claude returns is measured on that server-made image, so it cannot be mapped back onto the page reliably. For coordinate work, rasterize the pages (convert them to pixel images) in application code, resize each one to the size Claude would process for the model's resolution tier, and send those images in place of the PDF.